Marta runs infrastructure for a game studio and keeps service tokens in one file on the server. Teammates have also saved credentials in the organization's settings on claude.ai, and with two places in play she can't easily tell which token a Claude Code session used.

Claude Code's self-hosted Agent Proxy has a setting for each place. It reads its secrets file from the path in `SELF_HOSTED_AGENT_PROXY_SECRETS_FILE`, which has no default. It also accepts, by default, the secrets and tokens that Anthropic sends from credentials saved in the organization's claude.ai settings, because `SELF_HOSTED_AGENT_PROXY_ACCEPT_INLINE_SECRETS` defaults to `true`. Setting it to `false` refuses them:

```bash
export SELF_HOSTED_AGENT_PROXY_SECRETS_FILE=/etc/agent-proxy/secrets
export SELF_HOSTED_AGENT_PROXY_ACCEPT_INLINE_SECRETS=false
```

The proxy's account must be able to read the secrets file and any `file:` paths listed in it. Both variables are read at startup.